**Q: I searched our Compliance API Activity Feed for Access Transparency records on a customer's Sealed Safety Data and found nothing. Did we misconfigure something?**

An empty result is what you should expect. Claude Platform currently produces no Access Transparency record for safety data kept in a bucket. As a result, the Sealed Safety Data of your Enterprise Frontier Safeguards (EFS) customers has no such records to find.

The feed you searched is the correct place for the Access Transparency records that do exist: they go to your platform's Compliance API Activity Feed and not directly to customers. If a customer asks for records covering their Sealed Safety Data, tell them that none exist on Claude Platform at present.